**Left `interleaved-thinking-2025-05-14` in a Claude Opus 4.6 request by accident on Claude Platform on AWS. No error came back. Bug?**

That's expected. The beta enables thinking between tool calls for extended thinking, and it has no effect on Claude Opus 4.6. These platforms accept it on any model and ignore it where it does nothing:

- The Claude API
- Amazon Bedrock (`bedrock-mantle`)
- Claude Platform on AWS
- Claude Models on Google Cloud (Anthropic managed)
- Claude Models on Google Cloud (Google managed)

On Amazon Bedrock (`bedrock-runtime`), the beta is sent in the `anthropic_beta` array of the request body:

```json
{
  "anthropic_beta": ["interleaved-thinking-2025-05-14"]
}
```